Priya runs a small translation bureau and plans to have an agent process fifty client documents in fifty separate runs. She wonders whether she has to set up a machine for each run, and whether a file left behind by one run will show up in the next.

In Claude Managed Agents, she creates one Environment, the definition of where sessions run, and many sessions can reference it. Each session still gets its own fresh, isolated container with no shared filesystem, so nothing left by one run appears in another. The environment's `config.type` is either `cloud`, which Anthropic manages, or `self_hosted`, which uses her own infrastructure via `ant beta:worker`.

Environments are not versioned. If Priya changes hers later, she should keep her own log of what she changed.